**Sunsetting the old model, keeping the product.** Our Claude-powered meeting-notes app is switching to a newer Claude model. My plan was to replay the same prompt tricks that helped last time and watch the eval score. Sound?

Hill-climbing fits a migration well: run a fixed eval, read the failures, change something, and run again. The weak part of your plan is where the changes come from. A newer Claude model can bring breaking changes and behavioral shifts, so read Anthropic's model-migration guidance alongside the `/claude-api hillclimb` flow and pick each round's edit with those differences in view. An edit that suited the previous model was chosen without knowledge of the new one.